A product marketer named Kwame keeps his launch notes in a Claude project and has several work apps linked to his Claude account. He asks his new agent to pull from those notes and one of the apps, and the answer seems to be missing both.

He's using Claude Duet (research preview), the proactive agent that has access to the memory, skills, and connectors already set up in Claude. A connector links Claude to an outside app. Two limits apply during the research preview. Claude Duet can't see all of your projects yet. Also, some connectors work only with limits in Claude Duet, and some aren't available there yet.

Kwame can look at the help center's list of limitations, which says which connectors are affected. To check what Claude Duet can reach, he can ask, "What do you know about me and my work?" and fill in the gaps.